**Resuming after a pause with two finished jobs**

Daniel's release bot launched two slow jobs, a test suite and a container build, and then the model asked to pause. Both jobs are now done. His first idea is to paste both outputs into a single reply to the pause request.

In the Claude beta Messages API, the pause request is a call to the wait tool (`wait_20261101`, named `wait`), and the request that follows it keeps the answers separate. The `wait` call gets a `tool_result` of its own. Each ready result goes in another `tool_result`, carrying the `tool_use_id` of the call that it belongs to.

Daniel therefore sends three `tool_result` blocks: one answering `wait`, one with the test call's `tool_use_id`, and one with the build call's `tool_use_id`. The API does not wait on his behalf, so sending this request is his code's job.